**What stays the same when Claude access is restricted on a network**

Existing API key authentication doesn't change, people on unmanaged networks keep using standard authentication, and a network with no restriction configured is not affected at all. An administrator on an Enterprise plan or in a Console organization can count on these three points when limiting a corporate network to approved Claude accounts. They make up the backward compatibility of Tenant Restrictions.